AWS PrivateLink can connect a VPC (virtual private cloud) to the endpoint of Claude Platform on AWS. Claude Platform on AWS is the Claude API platform that Anthropic operates and AWS Marketplace bills, and its base URL has the form `aws-external-anthropic.{region}.api.aws`. PrivateLink is a supported way to link a customer's VPC with that endpoint.